`read:org_audit` and `read:compliance_user_data` are scopes on Claude Platform that, in some organizations, let a key read the flagged messages of Safety Cases. The reach of such a key is not always limited to its own organization. Some of these keys can read the flagged messages of every organization under their parent organization. Safety Cases are served by the Safety Cases API, a beta part of the Compliance API.